"What do we gain from publishing a description that doesn't even list our tools?" asks Hana, product manager for a booking company's remote MCP server. She has to justify the work to her team.

The description in question is an MCP Server Card, a static public document about a remote Model Context Protocol server's identity and connection details. According to SEP-2127 (created 2026-01-21, now Final), cards without primitives (tools, resources and prompts) already enable four uses: autoconfiguration, domain-level discovery, reduced-latency metadata retrieval and registry integration.

Hana can plan around those four and leave tool advertising out of scope. SEP-2127 says that primitives can be added in a future revision, once the ecosystem has the right mechanisms to advertise them safely. Until then, clients obtain them at runtime through `tools/list`, `resources/list` and `prompts/list`.